Getting an AI review of the working branch and looking something up in an organization's knowledge base or coding patterns are two tasks a developer can do from within Claude Code. Both are offered by a plugin on the claude.com marketplace that connects Claude Code to a code review agent for GitHub and GitLab. The agent is called Greptile, and the plugin carries the same name.